**How does Claude pick meeting times for a lead, and what if my calendar isn't hooked up?**

Under the speed-to-lead skill in Anthropic's Small Business plugin, Claude is instructed to read the live calendar before proposing any time, and to respect working hours as well as travel time between jobs. With no calendar connected, it should ask the prospect when they are available and not make up plausible-sounding slots. The skill's gotchas file describes the cost of getting this wrong: the prospect chooses Thursday, the owner turns out to be booked, and a second exchange plus an apology follows, right when a fast response was meant to be the advantage.